While tidying the markup of a tutoring marketplace, a front-end contractor opens the browser inspector and finds two elements that appear in none of the team's templates. He wonders whether to delete them on cleanup, or add them to the base HTML so that they are always there.

He should do neither. The page embeds meetings with Zoom Meeting SDK Web Client View, the full-page Zoom meeting interface, and the SDK adds both elements to the DOM automatically:

- `#zmmtg-root` is the main meeting container.
- `#aria-notify-area` is used for accessibility announcements.

The zoom-meeting-sdk-web-client-view skill in the partner-built Zoom plugin is direct about them: "Do NOT manually create or remove these." The contractor therefore leaves both out of the templates and makes sure that his cleanup code does not remove `#zmmtg-root` or `#aria-notify-area`.